Retrieving a skill from a Foundry resource

Samir supports a hotel chain whose developers use Claude through Microsoft Foundry. He is adapting a script that looks up a skill with an `Authorization: Bearer` header, and he needs the Foundry form of the URL and credential.

With Microsoft Foundry, the beta Get Skill request is sent to the Foundry resource's own host, under the `/anthropic` path, and the key travels in an `api-key` header:

```bash
curl https://$ANTHROPIC_FOUNDRY_RESOURCE.services.ai.azure.com/anthropic/v1/skills/$SKILL_ID \
    -H 'anthropic-version: 2026-10-21' \
    -H "api-key: $ANTHROPIC_FOUNDRY_API_KEY"
```

Samir sets three variables. `ANTHROPIC_FOUNDRY_RESOURCE` holds the resource name that precedes `.services.ai.azure.com`, `SKILL_ID` holds the skill's unique identifier, and `ANTHROPIC_FOUNDRY_API_KEY` holds the key. The `/anthropic` segment sits before `/v1/skills/`, and `anthropic-version` is set to `2026-10-21`.